**Getting an open Claude Desktop app onto a newly installed version**

On a device with `disableAutoUpdates` set, a newer Claude Desktop version can be installed while the app is still open. For third-party deployments, v3.6556.1 (2026-10-22) handled this in two ways. Users on macOS, Linux and Windows (MSIX installs) got a notice reading "Relaunch to update". Administrators got a way to force the restart after a delay of 1 to 72 hours: set `installedUpdateEnforcementEnabled` to `true` and put the delay in `installedUpdateEnforcementHours`. Without an hours value, Claude waits 72 hours and then restarts once idle. One caveat applies to Windows (MSIX), where the app may remain closed until it is reopened.